**Workato on the needs of enterprises and SaaS platforms**

The Workato case study, published by Anthropic, describes parallel challenges for two groups. Enterprises need policy-driven access controls, audit trails and the ability to manage hundreds of agent connections across business units. SaaS platforms find that building agent connectivity infrastructure diverts engineering resources from core product work, and that supporting multiple AI providers requires constant adaptation. For the second group, Workato powers SaaS platforms to make their products agent-ready for thousands of customers.